The setup picked for a theater box office assistant on the Claude API seemed final until two follow-up runs came back: dropping one tweak altered nothing, and trying a leftover idea shortened the wait. Both outcomes edit the pick. In a measured latency search, where many speed changes are weighed on an eval, each result goes through a check that removes kept changes and adds untried ones, one at a time. A kept change whose removal moves nothing measurable on what it targets comes out, on the principle that fewer changes is better. An addition that helps goes in. Because the box office assistant gained a helpful addition, it now has a new result, and the check repeats once on that new result before the final re-run.